**A voucher that was redeemed twice**

Felix built an MCP (Model Context Protocol) server for a coffee shop's loyalty scheme. The redemption tool asks the customer to confirm, then grants a free drink on the retry. In testing, he sent the same retry twice within seconds and got two drinks, although every check passed.

His tool uses Multi Round-Trip Requests from the MCP 2026-07-28 specification, where the server's context travels in `requestState` and the client echoes it back. Felix had bound that state to the authenticated principal, a short TTL and an identifier for the originating request. Those measures narrow the replay window and block reuse by other users or on other requests, but they do not by themselves guarantee single use.

Where a given `requestState` must be consumed at most once, as with one-time redemptions, the server MUST enforce that invariant server-side. Felix has his server track which redemptions it has completed and refuse repeats.